Vaults in Claude Managed Agents, which hold credentials used for authentication, were touched by two changes on May 6, 2026. Background refresh became supported for vault credentials of type `mcp_oauth`. Webhooks also became supported, and their event types included vault lifecycle events as well as session lifecycle events. Claude Managed Agents is Anthropic's fully managed agent harness, launched in beta on April 8, 2026.